Four nonprofit and public interest organizations received Claude credits from Anthropic and built five access-to-justice tools between them. Rising for Justice contributed two, while Zealous, Mobile Pathways, and The Access Project each contributed one. Those five are part of a set of nine access-to-justice artifacts, or interactive tools, found in the Claude for Legal gallery.